**A git marketplace stops syncing because of its certificate authority**

A git plugin marketplace in Claude Desktop on 3P can stop syncing, with already installed plugins left in place, when its host's certificate leads only to an authority that Claude Desktop distrusts. This happens where git uses the filtered copy of a certificate file that Claude Desktop supplies, which omits those authorities. Giving the host a certificate from a different authority restores the sync. If the current certificate must stay, point `http.<url>.sslCAInfo` in git's system-level configuration at a certificate file that lists the authority.